**Q: We're scoping the work for async tools on the Claude Messages API. What has to live in our backend, and what does the API take off our hands?**

Four jobs belong to your application. It runs the work, such as the test suite or build. It keeps track of the running calls, meaning those answered with `status: "running"` that have no final result yet. It does the waiting, by leaving Claude's call to the `wait` tool unanswered until a result arrives. And it sends each result when it's ready, as a `tool_result` block for the original call.

The API takes none of these on. It keeps no connection open during a wait, measures no timeout and doesn't report running calls. It reads each call's state only from the conversation that you send.